Provisioning a Cardputer and later refining its apps are separate jobs, and Anthropic's cwc-makers plugin for Claude Code gives each one its own skill. For detect, flash, install and the gotchas of provisioning, the full playbook is `/m5-onboard`. Once onboarding is over and the work turns to iterating on apps through push, tail and REPL (an interactive read-eval-print loop), the skill to use is `/cardputer-buddy`.